Some capabilities lie beyond what any single agent architecture can achieve, and a strategic combination of patterns can unlock them. Combining patterns adds complexity, so the advice to do it applies when business needs justify that complexity. This position comes from Anthropic's Building Effective AI Agents guide, which closes its discussion of hybrid architectures by reminding teams that the simple architecture patterns do not bind them.